**`CLAUDE_CODE_SIMPLE_SYSTEM_PROMPT`**

`CLAUDE_CODE_SIMPLE_SYSTEM_PROMPT` chooses between Claude Code's full system prompt and a shorter one with abbreviated tool descriptions. The value `1` selects the shorter prompt on any model. The values `0`, `false`, `no`, and `off` select the full prompt on any model, even where an experiment or server configuration would otherwise pick the shorter one. Whichever prompt is active, the full tool set, hooks, MCP servers, and CLAUDE.md discovery stay in place.

```bash
export CLAUDE_CODE_SIMPLE_SYSTEM_PROMPT="1"
claude
```